**Briefing: the evals in the support-desk example run**

*Subject.* The "Single loop plan" at `examples/support-desk/example-run/plan/PLAN.md` in anthropics/single-agent-loop-kit came from an audit dated 2026-10-08 of a made-up retailer's support system. Alongside verdicts and a worklist, it settles how changes to the system are measured.

*Main metric.* Golden task completion was agreed with the person on 2026-10-08. It uses `evals/golden.jsonl` with `evals/run_eval.py`, which at that time held 12 end-to-end tasks. Grading looks at backend actions and the reply text, and it ignores the route a request took. Tags divide the tasks into per-agent slices.

*Baseline.* The starting system was measured on `KIT_MODEL=claude-opus-5` at 12 tasks x 2 reps. The measurement covered tasks complete, latency per task, tokens per task, model calls per task, and how far the score moved between reps. The numbers are not in the plan, since the measured results were removed after the run. The example-run README has the command that prints them from the recorded logs.

*The eval set aside.* `evals/routing_accuracy.jsonl` has 8 inputs, checks only which subagent is picked first, and has no runner. The plan says to leave it as is while the router exists and not to use it to compare designs, because it stops meaning anything once there is nothing to route to.

*Known gaps.* The plan noted three things the 12 golden tasks missed:

- No task checked that a full street address stays out of the reply; t07 checks only the action.
- No task asked to return an order that had not been delivered.
- No task had the customer push for an ineligible return; t05 and t06 ask once politely.